Students revising a topic can use a guide that lists the essential concepts, offers easier and harder self-check questions, addresses common misconceptions and links to the rest of the course. An educator can build one with AI after explaining students' study habits and whether they will work alone or in guided review. Before release, the educator confirms that answer keys are right, that the content matches the assessments, that it is clear and accessible, and that citations are in place where needed. This is Option 2, Study/Revision Guide, in the AI Fluency for Educators course on Claude Academy.